Yuki, a mobile developer, updated Claude Code this morning. She suspects that the service running her unattended tasks is still on the old release, and she is considering a reboot to be certain.

She can confirm it first:

```bash
claude daemon status
```

This command checks the supervisor, the background service that hosts Claude Code background sessions, including those dispatched from agent view (a research preview feature). When the running supervisor is on a different version than the `claude` she invoked, the command prints a warning that shows both versions. The mismatch happens after an update that the supervisor hasn't restarted into yet; after an auto-update, the supervisor restarts itself onto the new version and moves idle sessions over in the background.

The warning also names the fix. To pick up the new version, Yuki runs:

```bash
claude daemon stop --any
```